**Q: We have `permissions.blockWritesOutsideWorkingDirectories` on, and my Claude Code background session can't edit anything in the main checkout. How do I unstick it without turning the setting off?**

The session is waiting on a tool it lacks. Claude Code refuses a background session's edits in the main checkout until the session calls `EnterWorktree`, and with that key on, the session doesn't have the tool. Any one of three options lets it edit:

- Start the session with `claude --bg --worktree`.
- Set `worktree.bgIsolation` to `"none"`.
- Have Claude edit in a git worktree (a separate working directory with its own branch) made with `git worktree add`, located under the directory the session started in.